**The artifact effect: less evaluation**

"The artifact effect" is the label that Anthropic's AI Fluency Index (February 2026) gave its comparison of Claude.ai conversations with and without artifacts, meaning apps, code, documents or interactive tools. One side of the effect is a pitfall: users became less evaluative when Claude produced an artifact. Relative to non-artifact conversations, they were less likely to identify missing context (-5.2 percentage points), check facts (-3.7) or question the model's reasoning by asking it to explain its rationale (-3.1).